**Done with the Anthropic Terraform quickstart. What's the right order for cleanup?**

*I'd rather not hit an error halfway. It's one environment and one agent.*

Cleanup takes two steps, because the Anthropic Terraform provider (beta) enables deletion protection by default, and `terraform destroy` stops with an error while it's on.

First, add this line to both the `anthropic_beta_environment` block and the `anthropic_beta_agent` block:

```hcl
deletion_protection = false
```

Apply that edit, and only then destroy:

```bash
terraform apply
terraform destroy
```

Don't skip the `terraform apply`, since it's part of turning protection off. The two resources end differently: the destroy deletes the environment, whereas the Claude Managed Agents agent is archived.